An application that works with agents, sessions and environments in Claude Managed Agents (beta, Claude API and Claude Platform on AWS) operates under two statuses. HIPAA is marked not eligible. Zero data retention (ZDR) is also marked not eligible, unless the use is self-hosted Managed Agents under Legacy ZDR. In a request log, the paths that these terms cover are `/v1/agents`, `/v1/sessions` and `/v1/environments`.